The Message Batches API is Anthropic's tool for developers who use Claude to process vast amounts of data where real-time responses aren't necessary. Anthropic's examples are analyzing customer feedback and translating languages. A developer submits a batch of queries and Anthropic handles the processing, so the developer does not have to manage complex queuing systems or worry about rate limits.